**Remembering which kind of server is on the other end**

Marcus notices that his sales-reporting client sends a test call ahead of every real request to find out whether the Model Context Protocol (MCP) server is old or new. The traffic doubles and the answer stays the same.

Under MCP revision `2026-07-28`, the era is a property of the server, not of an individual request. Modern means per-request metadata (`2026-07-28` and later), and legacy means an `initialize` handshake (`2025-11-25` and earlier). Clients SHOULD cache the detected era for the lifetime of the server process on stdio, or of the origin on HTTP.

Clients MAY also persist the result across restarts of the same server configuration, re-probing if the cached assumption later fails. Marcus stores the era per process for stdio servers and per origin for HTTP servers, saves it between restarts, and probes again when a stored answer stops working.